An IT administrator, Noor, is writing setup guides for Claude Code and would like to cover the environments that staff really work in. She had planned to send out a survey. The Claude API's Claude Code Usage Report (`GET /v1/organizations/usage_report/claude_code`, response type `BetaClaudeCodeUsageReport`) already records this. Each record in the `data` array has a string field, `terminal_type`, that names the type of terminal or environment where Claude Code was used:

```json
"terminal_type": "iTerm.app"
```

Noor requests a day's records by setting the `starting_at` query parameter to a UTC date such as `2026-07-01`, then groups the results by `terminal_type` and counts them. Since each record also has an `actor`, she can see which user or API key worked in which environment. A request covers one day only, so she queries several dates for a broader picture.